**`tool_use_id` on Claude Code's tool result event**

`tool_use_id` is an attribute of `claude_code.tool_result`, the OpenTelemetry event that Claude Code logs when a tool completes execution. It is a unique identifier for that one tool invocation. Claude Code passes the same `tool_use_id` to hooks, so a record that a hook captured about a tool call and the telemetry event for that call carry matching values and can be correlated.